**Why Block benchmarks every effort level of every model**

Each use case that Block benchmarks is tested on all models and also at all of each model's effort levels, which include low, medium, high and xhigh. The reasoning is that model and effort together form a grid, not a single line: moving from medium to xhigh can seem almost like switching models, and Claude Fable 5 at low effort might beat a different model at xhigh. These were the October 2026 views of Bradley Axen, who leads AI capabilities at Block.